One value in a macOS Zoom Video SDK setup is generated by the server and stays valid for only a short time. The partner-built Zoom plugin's macOS environment variables reference, in the GitHub repository anthropics/knowledge-work-plugins, calls it `VIDEO_SDK_TOKEN` and classes it as runtime-only. Two required variables in that reference relate to the token: `ZOOM_VIDEO_SDK_SECRET` (server only) is used for its JWT signing, and `VIDEO_SDK_TOKEN_ENDPOINT` is the URL the desktop app fetches it from.